**Annotated record: one clean rep and one truncated rep in hillclimb `state.json`**

Below is a single eval case (an `Example`) in hillclimb state schema v2. Variant `v3` ran it twice, and each run is a `RepResult`.

```json
{
  "id": "summary-09",
  "prompt": "Summarize the meeting notes.",
  "split": "test",
  "meta": { "length": "long" },
  "results": {
    "v3": [
      {
        "rep": 0,
        "scores": { "coverage": 8 },
        "explanation": { "coverage": "Misses one action item." },
        "perf": { "latency_s": 4.2, "out_tokens": 310 },
        "attachment": "shots/summary-09-r0.png"
      },
      { "rep": 1, "status": "truncated", "scores": {} }
    ]
  }
}
```

**Case-level extras.** `split` is limited to `"train"`, `"val"` or `"test"`, while `meta` is a free-form `{ [k]: any }` sidecar. The other two optional fields, `tags` and `attachments`, are absent here.

**`rep`.** Numbering begins at 0. Both values could be dropped, because the default is the array index.

**`scores`.** Keys are metric ids and values are numbers.

**`status`.** Rep 0 has none, since the field exists only when a rep is something other than `'ok'`. Rep 1 was truncated, so it states that and its `scores` is the empty object `{}` instead of a zero.

**Optional detail on rep 0.** `explanation` stores the judge's rationale for each metric as a string. `perf` maps perf field ids to numbers. `attachment` is a relative path to a screenshot of that rep's output. Two further options are unused: `model`, the id of the model that produced the rep as taken from the response, and `transcript`, an array of `Turn` objects holding the conversation.